**The "Guided creation" posture for Claude**

"Guided creation" is a governance posture in which Claude users can create personal skills and share skills and their own plugins with peers, while peer-to-org sharing is disabled. Champions, the adopters who drive Claude use in each department, review skills and promote the best ones to team plugins. The skill and plugin policy settings in Organization settings are:

- Skills: On
- User-created skills: On
- Skill sharing: On
- Publishing: Off